**My project is brand new and only lives on my laptop, no remote yet. Can I still run `/security-review` in Claude Code?**

You need a remote first, because `/security-review` diffs your branch against `origin/HEAD`, the local ref recording the `origin` remote's default branch. Add one and fetch before creating the ref:

```bash
git remote add origin <url>
git fetch origin
```

If the remote is empty, push your branch first, then name that same branch in the set-head command:

```bash
git push -u origin HEAD
git remote set-head origin <default-branch>
```

In the empty-remote case, `origin/HEAD` points at the branch you just pushed. `/security-review` therefore sees an empty diff until your branch diverges from it.